The judge model in the end-to-end evaluation of the Claude Cookbook guide "Retrieval augmented generation" (published July 2, 2024) compares each Generated Answer, the response from the retrieval pipeline, with a Correct Answer, the reference. Claude 3.5 Sonnet was the judge in the recorded run. Its verdict is a `<content>` element that holds an `<explanation>` and an `<is_correct>` value of true or false:

```
<content>
<explanation>The Generated Answer is correct. ...</explanation>
<is_correct>true</is_correct>
</content>
```